Tools for verification, debugging and orchestration, produced during AI coding sessions and meant to be reusable, ended up at one company as a sprawl of one-offs that could not be maintained. This happened as the coding sessions became more ambitious. The company was Datadog, and the account comes from the description of its Code with Claude session on building a universal machine tool for Claude Code.